**Q: What happens if I don't hook any tools up to Anthropic's productivity plugin? And where do I look if I use something different from the defaults?**

Without connected tools, you manage tasks and memory manually. The README for the productivity plugin, in Anthropic's knowledge-work-plugins repository, recommends connecting your communication and project management tools for the best experience.

For the second question, open the plugin's CONNECTORS.md file. It lists alternative tools in each category, and the categories named in the README are chat, email and calendar, knowledge base, project tracker and office suite. The README also points to CONNECTORS.md in two other situations: when you see placeholders you don't recognize, and when you need to check which tools are connected.